US-only inference for a Claude API call made from Python takes one extra keyword argument. A developer writes the Messages API request as usual, with a Claude 4.6 or later model, and adds `inference_geo="us"` directly to the arguments of `client.messages.create`. The example below asks `claude-opus-5-6` a question through the Anthropic Python SDK, with inference confined to infrastructure in the US.

```python
client = anthropic.Anthropic()

response = client.messages.create(
    model="claude-opus-5-6",
    max_tokens=1024,
    inference_geo="us",
    messages=[{"role": "user", "content": "Suggest a name for a hiking blog."}],
)
```